"How much of my first call has to change?" asks a florist's freelance developer, whose bouquet-ordering bot already works on the Messages API but resends the full chat each time.

Very little. Opening a message thread (a beta feature that keeps the conversation on the server briefly) uses the same first request: the whole conversation, `system`, and `tools` if the bot has any. Two additions turn it into a create request, shown here with the Python SDK:

```python
first = client.beta.messages.create(
    model="claude-opus-5-6",
    max_tokens=1024,
    system="You help customers order bouquets.",
    messages=[{"role": "user", "content": "I need flowers for Saturday."}],
    thread={"type": "create"},
    betas=["message-threads-2026-08-12"],
)
```

The API stores the conversation, Claude's reply included, under the response's `id`. The bot keeps `first.id` for the next turn and still saves its own copy of each message, since threads are short-lived.